**Offering a coordinator both a cheap worker and copies of itself**

A coordinator in a Claude Managed Agents (beta) multiagent session may need a low-cost reader for most tasks and a full-capability copy of itself for a few. The order of setup matters: `client.beta.agents.create` in the Python SDK makes the worker first, and the returned `worker.id` is used when creating the coordinator. That ID is only a reference, so the worker keeps its own model, system prompt and tools. Inside the coordinator's `multiagent` block, both choices appear in `predefined_agents`:

```python
"subagents": {"type": "enabled", "predefined_agents": [worker.id, {"type": "self"}]}
```